A new volunteer coordinator at a food bank has inherited years of old questionnaires from her predecessor. Before writing another, she wants to find last spring's version and see what it asked, screen by screen, and she asks whether Claude can look these things up.

With the SurveyMonkey plugin from the Claude marketplace, seven tools serve for looking up surveys and their contents. At the level of whole surveys, the plugin has `search_surveys` and `get_survey`. Pages have a plural and a singular tool, `get_pages` and `get_page`, and questions have the same pair, `get_questions` and `get_question`. A seventh tool, `get_question_types`, concerns the types of question. Finding last spring's questionnaire matches `search_surveys`, and reading through its contents matches the page and question tools. Apart from these seven, the SurveyMonkey plugin also lists a `get_server_info` tool among its 20 tools.